The Engineering plugin is an optional part of the sprint retro and on-call handoff workflow in Claude Cowork. It supplies the `/tech-debt` and `/standup` skills, but the workflow doesn't depend on them. If an admin manages plugins and the Engineering plugin isn't available yet, the user skips the plugin step and gives Claude a plain prompt that asks for the retro and the handoff. That prompt works without the plugin.